# Questions and Answers: What Nonprofits Have Said About Claude

These answers draw on testimonials that Anthropic publishes for Claude for Nonprofits, its offering for nonprofit organizations. Each claim belongs to the nonprofit that made it.

**Can a very small team use Claude for policy work?**
Two organizations say that they have. At one, a government affairs team of a single person used Claude's help to convert an analysis of more than 750 state anti-trafficking policies into recommendations that local advocates can bring to their legislators. Another, "with a team smaller than a soccer squad," said that Claude Code, Anthropic's coding tool, helped it rapidly prototype and iterate on a tool for citizen feedback. That tool turns WhatsApp messages, voice notes and forms into clustered reports that are traceable, so that governments see the voices as well as the aggregated suggestions.

**Is there an example of use in Colombia?**
Colnodo, which helps to bring internet access to rural communities in Colombia, said that it uses Claude to improve the monitoring of its projects and to build a platform holding global information on Community-Centered Connectivity Initiatives.

**Did the skills suit international organizations from the start?**
Not according to one global nonprofit that tested all of them. It told Anthropic that the first version assumed a small US charity, and it reported that the next version took Colombia's context into account in a job posting for a role in Bogotá.

**Did other nonprofits help shape the tools?**
Best Friends said that it belonged to Anthropic's design partner circle and was impressed by how fast feedback became practical improvements.